Most of what a used bookstore's cataloging agent does is routine: read a title, look up an edition, fill in fields. It goes wrong only when it plans a large mixed shipment badly. The developer works through Claude Models on Google Cloud (Anthropic managed) and wants to check which Sonnet and Haiku versions are supported for getting planning help mid-task.

The advisor tool suits work like this, where most turns are mechanical but the plan matters. A faster executor model generates the bulk of the tokens and consults a higher-intelligence advisor model. On this platform the tool is in beta on the Messages API, and its model list includes:

- Sonnet: Claude Sonnet 5.6, Claude Sonnet 5.5, Claude Sonnet 5 and Claude Sonnet 4.6.
- Haiku: Claude Haiku 5.5 and Claude Haiku 4.5.

Requests send the beta header `advisor-tool-2026-03-01` and add a tool of type `advisor_20260301` to `tools`.